A custom command for `@` path autocomplete can be skipped silently in Claude Code even though it sits in a valid settings file. One cause is the status line and file suggestion gates: under them, Claude Code disables the command or executes only the managed value that your organization deployed, and no warning tells you that yours was passed over. The key affected is `fileSuggestion`, which may otherwise be placed in user, project, local, or managed settings.